In Claude Managed Agents, async tools are switched on at the moment a session is created. From then on, Claude and its subagents can keep working while their tools run, and Claude can also respond to the user's messages during that time. Claude Managed Agents was in public beta when Anthropic launched async tools on December 9, 2026, with support for Claude Opus 4.8 and newer models.